An event planner keeps her notes in one workspace tool and her designs in another, and she would like her business summary to land there. The business-pulse skill in Anthropic's small-business plugin follows her stored output preference when it is docx, md, notion or canva, delivering the same content in that form. Docx and md produce a DOCX or markdown file. Notion produces a page created through the connector at a named destination, never overwriting. Canva produces a Canva Doc through the Canva connector, a new design each run that is named with the date, with tables turned into lists. If Notion or Canva is not connected, Claude falls back to the visual artifact, the HTML pulse page, and says that the missing connection is the reason.